**What happens when a HIPAA-enabled organization sends the `thinking-display-titles-2026-12-01` header to the Claude Messages API?**

The request returns a 400 error. That beta header relates to thinking titles, and thinking titles aren't HIPAA eligible.

Turning off thinking is a separate matter and is HIPAA eligible on `/v1/messages` with `thinking`. A HIPAA-enabled organization can set `thinking.type` to the value a supported model accepts, for example `"between_tools"` on Claude Sonnet 5.5 at `high` effort or lower. If shared client code attaches `thinking-display-titles-2026-12-01` to every call, remove the header for requests from that organization.